**`getconf ARG_MAX` says 2 MB on my Linux box, and my prompt is nowhere near that. So why does my Claude Code self-hosted runner's wrapper script report `Argument list too long`?**

You're checking a different limit. The `getconf ARG_MAX` figure, often 2 MB, caps all arguments and the environment together. Linux separately limits each single argument to 32 memory pages, which comes to 128 KB with the usual 4 KB pages.

That per-argument cap is the one that hits wrapper scripts in Claude Code self-hosted environments, a public beta on Team and Enterprise plans. If your wrapper combines the control plane's prompt and your own text into a single `--append-system-prompt` value, the session fails to start once that one value reaches 128 KB, even when the total is far below `ARG_MAX`.